**I've always counted a declined RFQ as lost business. Does Claude for Manufacturing see it the same way?**

It doesn't. The bid/no-bid reference file (`bid-no-bid.md`) for the plugin's `customer-inquiry-intake` skill counts a defensible no-bid, meaning a well-reasoned decision not to quote, as a win. Its argument is about cost: preparing a quote often takes hours from the most senior person in the department, and "quoting a job you will lose, or one you should not want, is pure cost." It names four cases: the wrong material, a tolerance the plant has never held, a size outside the envelope and an impossible date. Each describes a job that either isn't won or is won and then loses money. Declining such a request for quote (RFQ) gives those hours back to RFQs the plant can win.